Everything passed in testing. A bike-shop repair estimator sent its Amazon Bedrock requests through a small proxy that attached each shop's identifier as an HTTP header, and no error appeared. Yet none of those requests were credited to a shop.

The identifier is a user profile ID, Claude Platform's way of attributing requests to end customers, and the header was `anthropic-user-profile-id`. Amazon Bedrock doesn't read that header. A request with the ID only there is unattributed, and an error can't be relied on to reveal the mistake.

The ID belongs in the request body, as a top-level `user_profile_id` field (for `Converse`, inside `additionalModelRequestFields`). The SDK client for the Claude API has the same flaw here, because it places the ID in the header, so it shouldn't be used for Amazon Bedrock. The latest `bedrock-mantle` client, `AnthropicBedrockMantle` in Python, writes the body field for you.